**generateJWT and SDKAuth in the Zoom plugin's bot authentication flow**

`generateJWT` is the first step of the bot authentication flow in the Zoom plugin's meeting-bots guide. It builds a JWT (JSON Web Token) issued now, expiring 24 hours later, and signed with HS256 using the secret. The second step passes the token to the Zoom Meeting SDK through `SDKAuth` and waits for the `onAuthenticationReturn` callback.

```cpp
void generateJWT(const string& key, const string& secret) {
    auto iat = chrono::system_clock::now();
    auto exp = iat + chrono::hours{24};
    
    m_jwt = jwt::create()
        .set_type("JWT")
        .set_issued_at(iat)
        .set_expires_at(exp)
        .set_payload_claim("appKey", claim(key))
        .set_payload_claim("tokenExp", claim(exp))
        .sign(algorithm::hs256{secret});
}

AuthContext ctx;
ctx.jwt_token = m_jwt;
m_authService->SDKAuth(ctx);
```